`BetaOrganizationWebhookEndpoint` is the Claude API object that describes one organization webhook endpoint in the `data` array of the beta call `GET /v1/organizations/webhooks`. Its fields are `id`, `name` (a short label), `description` (notes), `url` (the HTTPS URL that deliveries are sent to), `state`, `disabled_reason`, `enabled_events`, and the RFC 3339 timestamps `created_at` and `updated_at`. Both `name` and `description` are empty strings when none were given.

```json
{
  "id": "id",
  "created_at": "2019-12-27T18:11:19.117Z",
  "description": "description",
  "disabled_reason": "disabled_reason",
  "enabled_events": ["external_key.failed"],
  "name": "name",
  "state": "disabled",
  "updated_at": "2019-12-27T18:11:19.117Z",
  "url": "url"
}
```